**Rewriting a Boto3 script in Rust: where does `bedrock-2023-05-31` move to?** *It currently sits in my JSON payload for Claude on Amazon Bedrock.*

It moves from the body to the client builder. That string is the API version, and on the `bedrock-runtime` endpoint each client sets it in its own place. Boto3 carries it as a body field, spelled with an underscore:

```python
body = json.dumps(
    {
        "max_tokens": 256,
        "messages": [{"role": "user", "content": "Hello, world"}],
        "anthropic_version": "bedrock-2023-05-31",
    }
)
```

The Anthropic Rust SDK takes it as a default header, spelled with a hyphen:

```rust
let client = bedrock::ClientBuilder::from_env()
    .region("us-west-2")
    .default_header("anthropic-version", "bedrock-2023-05-31")
    .build()?;
```

In Rust, that line is required for models numbered 4.6 or lower, such as Claude Opus 4.6, since they don't support API version `2026-10-21` on Bedrock.